Someone on a weather-routing team for cargo ships hears that eligibility for zero retention on Claude's most capable models has been confirmed, and asks what has to be clicked next, and by whom.

An Organization Admin accepts the terms for Enterprise Frontier Safeguards (EFS), which is in beta. The full sequence for an organization's own use on Claude Platform is:

1. Open the Programs page in the Claude Console (platform.claude.com/settings/programs). If **Enterprise Frontier Safeguards** isn't shown, apply for it.
2. After Anthropic confirms eligibility, an Organization Admin accepts the terms from that Programs page.
3. Follow the EFS setup guide for the platform in use.

Accepting gives access only to organizations that don't process protected health information. Access on Amazon Bedrock comes through AWS, and on Claude Models on Google Cloud (Google managed) through the Anthropic account team.